**Comparing the six playground templates**

The playground plugin in Anthropic's claude-plugins-official GitHub repository supplies the `playground` skill, headed "Playground Builder". Whatever the topic, the skill produces the same kind of object: a self-contained HTML file with interactive controls on one side, a live preview on the other, and a prompt output with a copy button at the bottom. The user explores by adjusting the controls and then carries the generated prompt back to Claude. The templates differ in the subject that each one covers.

Two templates deal with review. `document-critique.md` is for document review and handles suggestions through an approve/reject/comment workflow. `diff-review.md` is for code review, covering git diffs, commits and PRs with line-by-line commenting.

Two others have "map" in their names but serve different ends. `concept-map.md` is for learning and exploration, including concept maps, knowledge gaps and scope mapping. `code-map.md` is for codebase architecture, including component relationships, data flow and layer diagrams. Both `code-map.md` and `diff-review.md` concern code, but the first addresses the structure of a codebase and the second addresses changes under review.

The remaining pair divides visual work from data work. `design-playground.md` supports visual design decisions about components, layouts, spacing, color and typography. `data-explorer.md` supports data and query building with SQL, APIs, pipelines and regex.